**Q: Finance wants to know how many tokens each developer uses in Claude Code and roughly what that costs. We're on the Team plan. How do I get it per person?**

On Claude for Teams and Claude for Enterprise plans, you have two routes to per-user token counts and cost estimates for Claude Code. One is to configure OpenTelemetry export. The other is to export the spend report from your organization's analytics settings. That report lists token usage and estimated usage-credit spend, broken down per user and per model. Its spend figures are estimates. The CSV export on the dashboard at claude.ai/analytics/claude-code is a different download: it contains contribution data, so use one of the two routes above for tokens and cost.